Admin permissions granted through a custom role on a Claude Enterprise plan sit outside the precedence chain that governs capabilities. These permissions give access to administrative areas such as billing, identity, or privacy. No organization-level toggle gates them, and neither do a member's own settings. If a member's custom role grants an admin permission, the member has that access.